Farah, an enzymologist in an organization with HIPAA compliance enabled, keeps copying protein entries from UniProt into her chat by hand. She asks Owen, an Owner, whether Claude could look them up itself.

Claude Science (beta) plugins can look things up on research sites such as UniProt once an Owner allows it. Owen goes to **Organization settings > Capabilities**, turns on the **Allow network egress** and **Allow plugin-listed web requests** toggles, and accepts the notices.

He weighs two consequences first. Claude can then send data to those sites, and both settings also apply outside Claude Science, so the change reaches beyond Farah's research work. Claude Science is not HIPAA eligible and isn't covered under the Business Associate Agreement (BAA), which means protected health information must be kept out of it and access limited to members who don't use it in Claude.